When Claude Fable 5.2 launches more subagents than the work requires, the first things to review are any delegation instructions in agent files, skills and the system prompt. Excess delegation is also the only reason to edit the subagent tool's description. That edit pays off most where subagents consume a large share of tokens and the harness already encourages handoffs. A setup that never asks for delegation and describes the tool plainly can probably keep its description.